**`resolved to the shared checkout` and `is in a different worktree`**

These two phrases describe a command's working directory in a Claude Code refusal message. They appear in a session isolated in a worktree when Claude tries a command that would run in the main checkout, which the message calls the shared checkout, or in another worktree located inside the main checkout. Claude Code does not run the command. No step is required from you, because the refusal itself tells Claude how to proceed.